# What happens when a request to Claude sends no thinking setting

Thinking is reasoning that a Claude model may produce in addition to its visible answer. Omitting a thinking setting does not mean that none occurs, and this affects how measurements should be read.

**In a request to the model.** Without a setting, thinking stays at the model's default, and thinking tokens count as output tokens. Anthropic saw this while comparing answer formats on a 20-issue triage job with Claude Sonnet 5 and prompt caching on: about half of the responses contained thinking although none was configured. The headline result of that test, that a one-line final answer took 39% fewer output tokens and cost 13% less per run than the original two-line answer, is computed on totals that include those thinking tokens.

**In Claude Managed Agents.** When a session receives no thinking setting, Managed Agents' own settings for each model decide. On Anthropic's internal set of 79 scripted agent tasks, this produced different rates:

| Model | Requests using thinking | Attempts passed |
| --- | --- | --- |
| Claude Haiku 5.5, effort `medium` | 59% | 91% to 93% (three runs) |
| Claude Haiku 4.5 | 22% | 63% (one run) |

The thinking rates come from the October 7, 2026 runs and the pass rates from runs on October 8 and 9. Because the settings were not equalized, the pass rates compare the two models as Managed Agents serves them. They do not isolate model capability at identical settings.